**Q: What exactly is the sec-compliance-checklist.md file in Claude for Financial Advisors, and how current is it?**

It is a reference file for the compliance skill in Claude for Financial Advisors, Anthropic's plugin of advisor workflows for Claude Cowork. The file sits at `skills/compliance/references/sec-compliance-checklist.md` and is titled "SEC Compliance Checklist for Client-Facing Content." It describes itself as a snapshot of the rules as of July 2026. For high-stakes reviews, it says to verify against current SEC guidance and names two places to look: the Marketing Rule FAQ on sec.gov and the Risk Alerts from the Division of Examinations. The plugin's README adds that the project offers educational and operational support for advisors, not investment, legal, or tax advice.